Problem-solution fit is the exit condition of the Idea stage in Anthropic's Founder's Playbook, a guide to building an AI-native startup. A founder has found it on establishing qualitative evidence that they are solving a real problem for real people. The playbook says this evidence comes primarily from real human conversations and is established before the founder starts building the thing that solves the problem.